Fifteen minutes versus a week: that was the difference for one paying user who wanted to compare credit cards against a long list of personal criteria. The week went into working through the question with a traditional search engine. The 15 minutes came afterward, when the identical question was given to an asynchronous agent, and the conclusion matched. According to Anthropic's customer story on the company, the agent was Genspark's.